**Our managers would love to use Claude's smart reports in performance reviews, to see who's pulling their weight. That's a reasonable use, isn't it?**

It isn't, according to Anthropic. In announcing the smart reports beta for Claude Enterprise plans on September 10, 2026, Anthropic said the reports are for understanding adoption, and added: "They aren't designed and should not be used for evaluating individual performance or making employment decisions." That warning covers both rating a particular employee and making an employment decision about one. The intended use is learning how Claude has been adopted: an admin selects a team, and the report covers the work getting done with Claude, its cost, friction in sessions, and repeated patterns worth packaging as shared skills.